April 20, 2026 ended availability on Anthropic-operated platforms, the Claude API among them, for a model deprecated on February 19, 2026: `claude-3-haiku-20240307`. February 19, 2026 was also the retirement date, from which requests fail, for two other Claude 3-generation models. The one deprecated on October 28, 2025 was `claude-3-7-sonnet-20250219`, and the one deprecated on December 19, 2025 was `claude-3-5-haiku-20241022`. A partner-operated platform may show other dates for the same models.